**What can I log from each response besides the content?**

*I'd like one log line per Claude Messages API call in my tool loop: some identifier, token counts, that kind of thing. What's available?*

Each response in the loop includes `id`, `role` (set to `"assistant"`), `content`, `model`, `stop_reason` and `usage`. The `usage` object holds `input_tokens` and `output_tokens`. These are the values other than `content` from a tool-call response by `claude-opus-5-6`:

```json
"id": "msg_014p7gG3wDgGV9EUtLvnow3U",
"role": "assistant",
"model": "claude-opus-5-6",
"stop_reason": "tool_use",
"usage": { "input_tokens": 610, "output_tokens": 74 }
```

The final response of that same loop had the same fields with its own values, including the ID `msg_018gCsTGsXkYJVqYPxTgDHBU`, `end_turn` as the stop reason, 720 input tokens and 41 output tokens.